**What's the monthly review of an AI pilot supposed to show?**

According to Anthropic's Enterprise AI Transformation Guide, a monthly business review should present trend analysis showing whether the pilot's trajectory will meet its success thresholds. The review should also carry early warning indicators, meaning signs of trouble in the data. The guide offers two examples: user engagement that declines after the initial month, and efficiency gains that plateau. Monthly business reviews are the middle layer of the review cadence that the guide suggests considering, between the weekly dashboards used in stakeholder reviews and the quarterly executive briefings.